**We're about to sign up for a Claude Team plan. Is there somewhere to put our VAT number, or does that depend on something?**

It depends on your location. The Claude Team plan signup may give you the option to enter a Tax or VAT ID, but the option isn't shown to every organization. Whether you see it is decided by the address information you enter while signing up: when that address is eligible for tax purposes, an optional field for the ID appears. Organizations that have already signed up can add or update the ID later from Billing Settings, with the change taking effect only on future billing cycles.